"The key reads our activity events fine, so why is the signed history not found?" A developer at an aquarium-supplies shop asks this after every request for it comes back `404`.

The key is not the problem. Claude Platform's transparency log, a beta part of Access Transparency for eligible customers, is read through the Compliance API with the same key and scope as the Activity Feed: a Compliance Access Key with `read:compliance_activities`.

The cause here is that the log does not exist yet. Anthropic creates an organization's log when the first Access Transparency event is recorded after enablement, and until that happens every transparency log endpoint returns `404`. If the shop has had no such event since Access Transparency was enabled, the developer's code should treat that response as "no log yet" and try again on a later run.